**My understanding: however an eval-driven latency search on the Claude API ends, spending ends right there. Correct?**

That holds for just one ending out of four. If the user says stop, nothing further is billed and the report shows what stands at that point. The other three endings are a finished plan, a met target, and budget or time reduced to the held-back amount. Those end the exploring, but the closing stages still follow. The two results get chosen (the fastest eligible configuration at no more than today's cost per task, and the fastest within the cost limit), every kept change is taken out once to see what it contributes, and the results are re-run with the baseline in a fresh pass.